# Worked example: tracing an unexpected edit with transcript view modes

Dana is working with Claude Code in the **Code** tab of Claude Desktop and notices that a configuration file changed when she had only asked for a bug fix. She wants to know why, so she turns to view modes, which set how much detail the chat transcript shows.

Her transcript is in **Normal** mode. Text responses appear in full, but tool calls are collapsed into summaries, so she can't see the individual steps.

She opens the **⋯** menu after the session title, selects **Transcript view**, and picks **Thinking**. Had the menu shown **View options**, she would have selected it and found the modes under **Transcript view** there. Thinking is on the list because Claude has already produced thinking in this session; until that happens, the menu omits it. This mode adds Claude's thinking while tool calls stay collapsed, which suits following the reasoning.

Reasoning alone doesn't show Dana which files were read before the edit. Ctrl+O cycles through the modes on both macOS and Windows, and she uses it to reach **Verbose**. Now every tool call, file read, and intermediate step appears along with the thinking. Verbose is the mode meant for debugging why Claude took a particular action.

Having found the file in question, she right-clicks its path in the chat. The same menu opens from paths in the diff viewer and the file pane. She chooses **Attach as context** so the file joins her next prompt. The menu also offers **Open in** for an installed editor such as VS Code, Cursor, or Zed, **Show in Finder** on macOS or **Show in Explorer** on Windows, and **Copy** for the **Absolute path**, **Relative path**, or **Filename**.